**Q: Beginner question. I read that Claude Opus 4.6 can output 128K tokens, so do I simply ask for that much and wait for one big reply?**

The 128K max output figure is right, but large outputs on Claude Opus 4.6 require streaming. Streaming means receiving the response in pieces as it is generated instead of waiting for a single finished reply, so set up your client that way before requesting something very long.

Two more facts help when working with this model. Opus 4.6 has a 1M context window for input. It also supports adaptive thinking, which is the recommended thinking mode on it. Keep in mind that it is an older Opus; the current one is Claude Opus 5.6.